**A conversation about protecting a templates folder**

Two engineers are configuring a TypeScript worker for a self-hosted environment in Claude Managed Agents (beta, header `managed-agents-2026-04-01`).

**Priya:** The agent works in `/workspace`, but it also has to look at report templates in `/opt/templates`. Where does that get configured?

**Tomás:** On the `AgentToolContext`. Tool calls execute in that object. It defines the working directory and the path policy, and it can download the session's skills as well.

**Priya:** Which options make up the policy?

**Tomás:** There are two. `allowedRoots` lists directories beyond the working directory that the file tools can reach, meaning `read`, `write`, `edit`, `glob` and `grep`. `readOnlyRoots` lists directories under which `write` and `edit` refuse paths. Python spells them `allowed_roots` and `read_only_roots`, and Go spells them `AllowedRoots` and `ReadOnlyRoots`.

**Priya:** So the first lets the agent open the templates, and the second stops those two tools from changing them. What about our style-guide memory store?

**Tomás:** It's attached with `access: "read_only"`. `EnvironmentWorker`, the helper that handles polling, setup and tool runs, puts the directory of such a store into `readOnlyRoots` without being asked.

**Priya:** Then the agent can't modify either folder.

**Tomás:** It can't through `write` or `edit`. The confinement is a guardrail for the file tools, not a sandbox, and it doesn't constrain `bash`. Neither option applies to a shell command.

**Priya:** And that holds for the memory store's directory too?

**Tomás:** Yes. The worker uses the same `readOnlyRoots` mechanism there, so the same limit holds. If our tool list includes `bash`, we can't count on the path policy to cover it.